"Beyond the basics with Claude Code" is a session from Code with Claude. Its description says it covers the mechanics that separate basic Claude Code use from "real leverage," and it names four of them: CLAUDE.md done well, wiring tools in with MCP, packaging team knowledge as skills, and using auto mode safely. Each topic is tied to a practice: CLAUDE.md to doing it well, MCP to connecting tools, skills to team knowledge, and auto mode to safe use.